Editors at a crossword publisher keep pulling raw Claude-written clues from the Console and pasting them into puzzles, skipping the formatting script. Meanwhile that script, which calls the API from a different Workspace, can't see the bulk job at all.

Both issues come down to how the Message Batches API scopes access. A batch and its results are isolated within the Workspace where the batch was created. Only API requests in that same Workspace, or users with permission to view Workspace batches in the Console, can reach them. The formatting script therefore has to make its requests in the Workspace that created the batch.

For the editors' shortcut, downloading batch results in the Console can be disabled, either for the whole organization or per workspace. Turning it off for the clue-writing workspace alone addresses this case.